**What does `/login` check for a gateway on our declared public block?**

When a Claude apps gateway's address is inside a block listed in a valid `gatewayInternalNetworks` managed setting (Claude Code v2.1.268 or later), `/login` applies three checks:

1. **Name resolution.** Every address the gateway's hostname resolves to is inside that one block. A name that also has records outside it is refused, private and IPv6 addresses included.
2. **Client address.** The developer's machine connects from inside the same block.
3. **Direct connection.** If `HTTPS_PROXY` applies to the gateway host, `/login` refuses.

When all three pass, the trust prompt, where the developer sees the gateway's TLS fingerprint, adds a line naming the machine's address, the gateway's address, and the declared block that contains both.